**Drawing only your own backdrop**

Two Claude Code mods might each call a Desktop app backdrop `night-sky`, so the scene name can't identify the owner by itself. A mod confirms both the plugin name and the scene before returning elements. The check goes in the `ui.render` hook for the `Backdrop` render site, since that hook fires no matter which mod set the backdrop. On v2.1.323 or later, the JavaScript hook body reads:

```javascript
if (e.props.plugin !== $.plugin.name || e.props.scene !== 'night-sky') return next(e)
const { Box, Text } = $.ui.resolve(e)
return Box({ backgroundColor: 'blue', children: [Text({ children: ['Night sky'] })] })
```